Stable is the status of structured outputs, Claude's support for output described by a JSON schema, on every platform that lists the feature:

* Claude API
* Amazon Bedrock, and Amazon Bedrock through bedrock-runtime
* Claude Platform on AWS
* Claude Models on Google Cloud, in both the Anthropic managed and the Google managed form
* Microsoft Foundry

None of these entries marks the feature as beta.